To greet visitors by name, an event check-in kiosk written in Python pulls the attendee's name from a typed message. Its first version decodes whatever text comes back and occasionally crashes. With structured outputs on the Claude API, the schema goes in `output_config`, and parsing is guarded by the stop reason:

```python
import json
import anthropic

client = anthropic.Anthropic()

response = client.messages.create(
    model="claude-opus-5-6",
    max_tokens=1024,
    messages=[
        {
            "role": "user",
            "content": "Extract the name: Maria Lopez is here for the workshop.",
        }
    ],
    output_config={
        "format": {
            "type": "json_schema",
            "schema": {
                "type": "object",
                "properties": {"name": {"type": "string"}},
                "required": ["name"],
                "additionalProperties": False,
            },
        }
    },
)

if response.stop_reason == "end_turn":
    texts = [block.text for block in response.content if block.type == "text"]
    print(json.loads(texts[-1])["name"])
else:
    print(f"No usable output: {response.stop_reason}")
```

Only `end_turn` leads to `json.loads`, which reads the last `text` block. Every other stop reason, including `max_tokens`, `refusal` and `schema_enforcement_failed` (possible on models later than Claude 5.5), falls to the branch that treats the response as having no usable output.